After upgrading an invoice-parsing service to the `anthropic` Python SDK 1.x, a developer sees `import httpx2` succeed even though his manifest never mentions that package. He is unsure whether to list it, and whether the old `httpx` line can go.

`httpx2` is the maintained fork of `httpx` that 1.x uses for HTTP. It arrives transitively, meaning that installing `anthropic` pulls it in. A project whose own modules import `httpx2` directly should still declare it:

```text
anthropic>=1,<2
httpx2>=2.0
```

The `httpx` entry depends on remaining usage. If the service still calls something else with `httpx`, such as a currency-rate API, the line stays. If `httpx` was present only for the SDK, it no longer needs to be declared.